When a team wants Claude in Slack to handle a particular tool correctly, or to follow a particular process, the knowledge can be delivered as a set of skills packaged together. Claude Tag, the second-generation Claude app for Slack, calls that package a plugin. For common tools Anthropic already offers ready-made ones, and nothing limits an organization to that list, since it can add its own as well.